**How many response cases does my handler need after I feed a result to Claude's running code?**

A continuation in programmatic tool calling has two outcomes. This Claude API feature lets Claude call your tools from a script in a code execution container, and it needs tool version `code_execution_20260120` or later. After you send a result, the code picks up where it paused and processes what you returned. Then one of these happens:

- **It pauses again.** The response holds more programmatic `tool_use` blocks, and you answer them all in one user message.
- **It completes.** The code execution ends, and Claude continues the turn toward its final response.

To tell the cases apart, read `stop_reason` and each `tool_use` block's `caller`. A pause has `stop_reason: "tool_use"` and a `caller` that names a code execution version.